`filter[]` is the optional query parameter that narrows the Claude API's Get Activity Summaries series (Claude Enterprise plan, `read:analytics` scope) to members of an RBAC group. Filters are written as `dimension:value`, and `rbac_group_id` is the only dimension supported. The value is either the tagged id (`rbac_group_...`, the form emitted in responses and by the spend-limits API) or a bare group UUID. Repeating the parameter ORs across groups, with at most 100 entries.

```
GET /v1/organizations/analytics/summaries?starting_date=2026-01-15&filter[]=rbac_group_id:{id}
```